**`Failed to spawn server process`**

`Failed to spawn server process` is an error message that can appear in the Ruby client from the Model Context Protocol (MCP) tutorial "Build an MCP client". The client supports Ruby, Python and Node.js servers, and this message points to the command used to launch them. The fix is to ensure that the relevant command, `ruby`, `python3` or `node`, is available on the machine.